**Jumping into the copy you just made**

Carmen, a research software developer, duplicated her Claude Code conversation to benchmark an algorithm. Now she wants to watch the duplicate without hunting through a list for it.

Everything she needs is in the confirmation that `/fork` prints after copying the conversation into a background session. It is one line showing the copy's state, such as `session running`, the name of its row in agent view, and its session ID for `claude attach`. Agent view is the research preview screen, opened with `claude agents`, that lists background sessions.

Clicking the name switches into the copy. Her current session moves to the background, the same as pressing `←`, and agent view opens the copy's session. From a shell, she can instead run `claude attach <id>` with the ID shown.